Doctolib, a healthcare company, rolled out Claude Code across its entire engineering team, according to Anthropic's December 9, 2025 article "How enterprises are building AI agents in 2026." Anthropic reported two results of the rollout: Doctolib replaced legacy testing infrastructure in hours instead of weeks, and it shipped features 40% faster.